**`caller` on `tool_use` blocks: always present? Which shapes?**

Every `tool_use` block from the Claude API includes it, and it records how the tool was invoked. Traditional tool use produces:

```json
"caller": { "type": "direct" }
```

A call made by code that Claude ran in the code execution container (programmatic tool calling, tool version `code_execution_20260120` or later) produces:

```json
"caller": {
  "type": "code_execution_20260120",
  "tool_id": "srvtoolu_abc123"
}
```

The extra `tool_id` points at the code execution run responsible. It equals the `id` of the `server_tool_use` block that made the call, so looking up `srvtoolu_abc123` among the `server_tool_use` blocks gives you the run that produced this `tool_use`.